**Skipped reviewer comments in private bitbucket.org and Azure DevOps repositories**

A colleague leaves feedback on your pull request, and Claude, which is following the pull request from Claude Code after `/ship` or `/steward`, doesn't pick it up. This follow-up work is called a watch. When the repository is private and is hosted on bitbucket.org or Azure DevOps, the fix for the skipped comments is to allow that reviewer.